**Q: Which models work with fallback credit? Need exact IDs.**

Fallback credit, the Claude Platform beta for retrying a refused request on another model without paying to cache the conversation twice, lists ten supported models:

- Fable: `claude-fable-5-2`, `claude-fable-5-1` and `claude-fable-5`
- Mythos: `claude-mythos-5-2` and `claude-mythos-5-1`
- Opus: `claude-opus-5-6`, `claude-opus-5-5` and `claude-opus-5`
- Sonnet: `claude-sonnet-5-6` and `claude-sonnet-5-5`

The feature is still in beta, so requests need the `fallback-credit-2026-07-01` beta header. Send it on every request that might be refused, because a refusal has a credit token only when its own request had the beta.